**Q: I'm building a status bar widget for my Claude Code background sessions. I found `~/.claude/jobs/<id>/state.json`, so I was going to parse that directly. Good plan?**

You found the right data but should read it another way. `~/.claude/jobs/<id>/state.json` holds the per-session state shown in agent view, Claude Code's research preview screen for background sessions. The files under `~/.claude/jobs/<id>/` are not a stable interface, though, so read the state through `claude agents --json` instead of parsing the file:

```bash
claude agents --json --all
```

The command prints sessions as a JSON array and exits. Adding `--all` includes completed background sessions. For each background session, your widget can read the `state` field, which is one of `working`, `blocked`, `done`, `failed`, or `stopped`.